A logistics software company has teams on different clouds. One calls the Claude API directly, one uses Claude Platform on AWS, and a third uses Claude Models on Google Cloud (Anthropic managed). All three want Claude to check current port news, and the architect wonders whether each needs its own scraping service.

The web search tool, which gives Claude real-time web content with cited sources, covers all three. On the Claude API, Claude Platform on AWS, and Claude Models on Google Cloud (Anthropic managed), it is available on all models through both the Messages API and Managed Agents.

A team using the Messages API adds a `web_search` tool to the request's `tools`. A team using Managed Agents adds the agent toolset, where web search is on by default. The Google managed offering on Google Cloud differs: it lists only the basic `web_search_20250305` tool through the Messages API.